**Review: a setup summary for async tools in Claude Managed Agents**

A developer submitted these project notes for an agent that uses async tools, the Managed Agents feature that keeps an agent responsive while its tool calls run.

```
Platform:     Claude Models on Google Cloud (Anthropic managed)
Model:        Claude Sonnet 5.6
Status:       generally available
Beta header:  none
Transcripts:  removed when the agent finishes
```

**Platform and model: correct.** This platform supports the same 14 models for async tools as the Claude API does: Claude Fable 5.2, Mythos 5.2, Fable 5.1, Mythos 5.1, Fable 5, Mythos 5, Opus 5.6, Opus 5.5, Opus 5, Opus 4.8, Sonnet 5.6, Sonnet 5.5, Sonnet 5, and Haiku 5.5. Claude Sonnet 5.6 is among them.

**Status: wrong.** Async tools are in beta here. They are also in beta on the Claude API and on Claude Platform on AWS.

**Beta header: wrong.** The feature requires `managed-agents-2026-04-01`. Beta headers are how the API gives access to experimental features and new model capabilities ahead of their arrival in the standard API. Only this header is listed as required.

**Transcripts: wrong.** Sessions are stateful resources, and a transcript persists until you delete it.

The corrected notes read:

```
Platform:     Claude Models on Google Cloud (Anthropic managed)
Model:        Claude Sonnet 5.6
Status:       beta
Beta header:  managed-agents-2026-04-01
Transcripts:  persist until deleted
```